**Q: I'm new to label transfer. I mapped my cells onto a reference with scANVI, and a big share of the cell-type predictions came back with low confidence. I assume that means I should throw those cells out as junk?**

Discarding them is not the advice in Anthropic's bio-research plugin. In the plugin's scvi-tools skill, the guide to scArches, a method for mapping query data onto a pre-trained reference model, says that many low-confidence predictions are caused by the query containing novel cell types. Its solution is to annotate the low-confidence cells manually. The guide's pipeline flags them by comparing each cell's highest soft prediction with a threshold that defaults to 0.5:

```python
soft = query_model.predict(soft=True)
adata_query.obs["prediction_confidence"] = soft.max(axis=1)
adata_query.obs["confident"] = adata_query.obs["prediction_confidence"] >= confidence_threshold
```